**Can we just pick a group structure for Claude Enterprise now and tidy it up later? We're keen to get moving.**

I'd prepare first. Choosing a group structure, the decision called Structure & Identity, comes first in a Claude Enterprise deployment, and it takes more work to change later than any other decision.

Check six prerequisites beforehand. Four are must-dos. Three of them block group setup outright: the identity provider connection with single sign-on enforced, the provisioning app, and a verified domain with claiming on. The fourth insures against lockout: at least two members holding the Owner role, done before you configure single sign-on. The other two, a group naming convention and an identified billing owner, can run in parallel.